**Seconds elsewhere, milliseconds in MCP**

Developers used to HTTP `Cache-Control: max-age`, DNS TTL records or the `maxAge` of GraphQL `@cacheControl` think of cache lifetimes in integer seconds. The Model Context Protocol (MCP) proposal SEP-2549 departs from those three and counts in integer milliseconds, as gRPC does with `grpc-retry-pushback-ms`, a retry hint from the server that serves another purpose but follows a similar pattern. The MCP field is `ttlMs`, which tells a client how long a list or read result stays fresh. SEP-2549 was created 2026-04-09 and is Final; requirements changed since then appear in the current specification.